A download target is the object that describes one file in a Claude connector tool's `complete` result, under the experimental `io.modelcontextprotocol/files` extension. Its `name` must have an extension and no folders, and Claude can shorten or change it. This target offers a CSV file:

```json
{
  "name": "q3-orders.csv",
  "mimeType": "text/csv",
  "size": 20971520,
  "digest": {
    "algorithm": "sha-256",
    "value": "Oc8Nw8lkNGMsrnY87ttPsxM_LQMU2sEeeLbd6zmwGmI"
  },
  "url": "https://download.example.com/d/01JD3V9P4Q?sig=...",
  "credentials": "omit"
}
```